A game studio uses Claude for character dialogue and creates a new workspace for each title. It wants every title's traces in its monitoring tool automatically, minus a noisy sandbox workspace where designers experiment.

On the Claude API, an OpenTelemetry destination is the OTLP endpoint setting that receives spans from the workspaces it covers. When adding one, pick a **Workspaces** option:

* **All** covers every workspace in the organization, including the Default Workspace and workspaces created later.
* **Selected** covers only the workspaces that you pick.
* **All except** works like **All**, without the workspaces that you pick.

The studio should choose **All except** and select the sandbox in the search box under the options. Future titles are then covered when their workspaces are created.

Coverage can overlap. The Claude API sends spans to every enabled destination that covers the workspace where the request or session runs, so two covering destinations both get them.